**Q: Planning ahead: if one worker dies partway through a big workflow run, I want partial results plus a list of the gaps. Can I ask for that?**

Yes, through the system prompt. With dynamic workflows in Claude Managed Agents (beta), the agent writes the workflow from what its prompt says, so a line about failures shapes how the run handles them. For a contract-review agent:

```text
One agent failing must not fail the run. List a contract whose agent failed as not covered.
```

The first sentence asks for a run that carries on past a failed agent. The second asks for the gaps to be reported, so you know which items got no result. Change the noun to fit your domain: a research agent would list a source whose agent failed, and a repository scanner would list a file.